find-a-rental, one of the skills in the Eno.vn plugin for Claude Code, finds a flat, house or room to rent in Vietnam on the eno.vn marketplace. Its coverage includes Ho Chi Minh City, Hanoi, Da Nang and the rest of the country. Beyond searching, the skill can ask the landlord about a listing. It is intended for situations where someone wants a place to rent.